**Q: Project document metadata, Claude compliance API: do I pass the filename or the project ID in the URL?**

Neither. The Get project document metadata endpoint in the Claude API has exactly one path parameter, `document_id`, and it is a string holding the document's own ID. That value is a tagged ID, one that looks like `claude_proj_doc_abc123`. Put it in place of `{document_id}` in `GET /v1/compliance/apps/projects/documents/{document_id}/metadata`:

```
GET /v1/compliance/apps/projects/documents/claude_proj_doc_abc123/metadata
```

The filename and the project are things you get back. They arrive in the response as `filename` and `claude_project_id`, so the path has no place for either of them.